A ticketing platform for regional football matches reaches its agents in three ways: a Python backend, a few terminal commands for the on-call engineer, and a smoke test made of raw HTTP calls. The agents now live on the company's own server, and the lead wonders which of the three must be replaced.

None of them. A self-hosted Claude Managed Agents server accepts calls from the official SDK, the `ant` CLI and cURL. They differ in how they learn the address. The SDK and `ant` take it from the `ANTHROPIC_BASE_URL` environment variable, so a plain `Anthropic()` client in Python finds the server once that is exported. The smoke test has its address written in the URL, so each `https://api.anthropic.com` has to become `$ANTHROPIC_BASE_URL`. All three authenticate with the server API key instead of a Claude API key.